A network-minded backend developer tidying the road trip planner from anthropics/claude-quickstarts sees the same vendor hostnames written in two places and wants to remove the duplicate or shorten it with a wildcard. Neither change is safe. The environment has an `allowed_hosts` list, and each vault credential has its own `allowed_hosts` list, and both must name the vendor host. They are written as exact hosts with no wildcards. The quickstart's CLAUDE.md treats this as an invariant and notes that dropping either entry makes the calls fail, each in a different way. So the National Park Service host and the Windy host each stay listed on the Claude Managed Agents environment and again on the credential that carries that vendor's key.